**Does our Enterprise plan type limit the analytics we get?**

*We're on a seat-based Claude Enterprise plan, and I heard the Claude Enterprise Analytics API is only useful on usage-based plans. Is that true?*

Only partly. Engagement and adoption data is available on every Enterprise plan, so your seat-based organization gets it too.

The plan type matters for the cost and usage endpoints, which report token usage and cost over time, both per user and for the whole organization. Those endpoints apply to usage-based Enterprise plans. On a seat-based plan like yours, they reflect usage credits only, so read any cost or usage figures you pull from them with that limit in mind.